Blender is a plugin listed in the Claude marketplace on claude.com, at claude.com/marketplace/plugins/blender. Its tagline on that listing reads "Natural language interface with the Python API and documentation." The Python API in question is Blender's own, and the listing carries an "Add to Claude" link for adding the plugin.